Developers get both a choice and a report when earlier content changes under a returned thinking block. On Claude models with preserved thinking, that change fails the prefix check. The choice is between rejecting the request with a 400 error and letting the Claude API discard the failing blocks, an option that comes at a cost; it is made with `prefix_mismatch_behavior`. The report, an account of which thinking blocks were discarded or allowed through, arrives in the response as `input_transformations`.